Priya leads a support-tools team at an online furniture shop. Her logs are filling with four-digit failure numbers from the feature that lets agents view a shopper's page, and she wants to sort them into buckets before handing out fixes.

The zoom-cobrowse-sdk skill, part of the partner-built Zoom plugin in the anthropics/knowledge-work-plugins GitHub repository, already divides Zoom Cobrowse SDK error codes into four categories:

- Session errors: 1001, 1002, 1004, 1011, 1012, 1013, 1015, 1016 and 1017
- PIN errors: 1006, 1008, 1009 and 1010
- Auth errors: 2001
- Service errors: 9999

The PIN codes fall numerically between session codes, so a simple range check would mix them up. Priya sorts by the explicit lists instead: 1006 belongs with the PIN errors, while 1004 and 1011 are session errors. For each code, the skill links to an entry in `troubleshooting/error-codes.md`.